Access revocation in Google Cloud is not a kill switch for Claude Managed Agents (beta) on Claude Models on Google Cloud (Anthropic managed). After the revocation, a session that was running carries on, and a scheduled deployment, which starts sessions on a schedule, is not stopped. Managed Agents has its own controls for these jobs. The `user.interrupt` event stops a session's model response immediately, although a running tool call can complete first. Pausing a deployment stops new scheduled runs and still allows manual ones, and archiving it ends the schedule permanently.